**Printing a Foundry reply as it arrives (synchronous Python)**

A command-line script may need to show Claude's answer bit by bit while it comes in from Foundry. In synchronous code with the Anthropic Python SDK, the script creates an `AnthropicFoundry` client, opens a stream inside a `with` block, and prints each chunk using `print(text, end="", flush=True)`. The chunks come from `stream.text_stream`, and the method that opens the stream is `client.messages.stream`, shown here with `claude-sonnet-5-6`.

```python
from anthropic import AnthropicFoundry

client = AnthropicFoundry(
    api_key="...",
    resource="my-resource",
)

with client.messages.stream(
    model="claude-sonnet-5-6",
    max_tokens=1024,
    messages=[{"role": "user", "content": "Hello!"}],
) as stream:
    for text in stream.text_stream:
        print(text, end="", flush=True)
```